`/managed-agents/webhook` is the Anthropic webhook route in the claude-quickstarts version of the Linear × Claude Managed Agents example, an app that bridges Linear with Anthropic's hosted agent runtime. It replaces the route used by the old claude-cookbooks version.

```
old: /cma-webhook
new: /managed-agents/webhook
```

Anyone who set up the old version needs to update the endpoint URL in Claude Console → Manage → Webhooks so that it uses the new route.